Join errors in the Zoom Meeting SDK for Web call for two checks, according to the `zoom-meeting-sdk-web` skill in the partner-built Zoom plugin. The first is how the signature is generated. The second is the spelling of the password parameter, which appears in two forms, `passWord` and `password`. For Component View, the SDK's embeddable option, the correct field in `client.join({ signature, sdkKey, meetingNumber, userName, password })` is lowercase `password`.